A student who wants to use a university-sponsored Claude account from a browser, on either a computer or a phone, can do so with any web browser. The login to use is the student's university email address. The site to open is claude.ai, which is the web access point for Claude for Education and works on mobile browsers as well as desktop ones.